If the latest signed checkpoint of an Access Transparency transparency log (beta) has tree size 1207, a consistency request through the Compliance API accepts any starting size from 1 to 1207. Asking from 1207 itself yields the empty proof, while 0 or 1208 yields `400`. The starting size is the required integer `from` on `GET /v1/compliance/transparency_log/consistency`, an endpoint that also allows an optional `organization_id` string.